**How to repeat the Binder Gauntlet control back-test on a new target**

Binder Gauntlet is a binder-design guide in the anthropics/life-sciences GitHub repository. Its control back-test asks whether the structure-prediction screen that scored a design panel recognises proteins known to bind the target and rejects those that do not. The page `binder-gauntlet/backtests.md` ran it on PD-L1 and describes how to repeat it elsewhere.

**1. Collect the control sequences for your target.**
- The natural partner, taken from a deposited complex.
- Any public engineered binder.
- Known binders in whatever formats exist. Make antibodies single-chain the same way the back-tests page does, and label them as your own construction.
- A shuffled sequence.
- Two or three unrelated folded proteins of similar size.
- Same-format binders of *other* targets, which serve as decoys.

**2. Run them through your session's screen, unchanged.** The programs, settings, construct, alignment, seeds and best-of-n rule must all be the ones your session used for its panel. For a sense of cost, the 26 public sequences of the PD-L1 back-test took under an hour on one data-centre GPU.

**3. Report the results.** Give values per program and combined, set beside your panel's range, in the table format of Part 3 of the guide's rubric (`rubric.md`).

**4. Pass the limits on with the numbers.** The back-tests page names four. The negatives are presumed negatives. The constructs are not the marketed formats. Reference proteins that survived to market or clinic validate no threshold. Structure-predictor confidence is not affinity.